**Q: Am I remembering correctly that Figma pointed to Sonnet as the model that made Figma Make possible?**

You are. According to Anthropic's case study of Figma, the Figma team identified Claude Sonnet as its breakthrough moment. The team meant something specific by that: it was the point when code generation became good enough to enable its vision for Figma Make, the product that creates interactive prototypes or apps from descriptions or existing Figma designs. The case study attaches no version number to Claude Sonnet in this statement, and the judgment is the Figma team's own.